To fetch short-lived tokens for your model gateway, a self-hosted Claude Managed Agents server needs to know where your callback lives, how to authenticate to it, and where to trade the callback's signed assertion for an access token. The first two answers go under `assertion` as `url` and `auth`. The third goes under `exchange` as `token_url`, beside a `grant_type`. Both sections sit in `inference.credentials`, with the supplier set to `oauth_exchange`:

```yaml
inference:
  credentials:
    supplier: oauth_exchange
    exchange:
      token_url: "https://login.example.com/oauth2/token"
      grant_type: "urn:ietf:params:oauth:grant-type:jwt-bearer"
    assertion:
      url: "https://app.example.com/assertion"
      auth: { type: mtls, cert_file: /etc/callback/client.pem, key_file: /etc/callback/client.key }
```